**Runbook: merging two teams' workspaces in the Claude Console**

The Search and Ranking teams are combining. Each has a workspace on Claude Platform, meaning a division of the organization with its own members and API keys. The Search workspace stays, and the Ranking workspace is retired.

**1. Rename the surviving workspace.** On the Workspaces page, select Search from the list, open its three-dot **More actions** menu and choose **Edit details**. Change the name or color and save. This works because Search isn't the default workspace, which can't be renamed, archived or deleted.

**2. Trim the membership.** Two people are moving to other projects. On the Members page (`platform.claude.com/settings/members`), pick the workspace in the **Workspace** dropdown first. If the dropdown shows **All**, **Remove member** removes the person from the organization instead. With the workspace selected, open **More actions** at the end of the member's row, choose **Remove member** and confirm with **Remove**.

**3. Move traffic off Ranking.** Finish this before step 4, because archiving can't be undone. Within seconds it archives every Developer API key created for that workspace, and keys scoped to the organization can no longer act in it.

**4. Archive Ranking.** Open the workspace's **More actions** menu, read the name once more and select **Archive workspace**. Archiving the Claude Code workspace by mistake would stop the organization's members from signing in to Claude Code through Console billing.

**5. Check the result.** Ranking is now deactivated, and its historical data remains for reporting. The Admin API still lists its keys, each marked as archived, so their presence in a listing is expected.